An entry marked Failed carries a note saying that it no longer applies because the automated check passes. A developer at a piano-tuning scheduler opens the removal dialog and finds wording unlike what teammates described for other entries.

This is the one case on the Security posture page in claude.ai where the clear confirmation does not depend on which refusal message appeared. It applies when the attestation has the value Accepted risk or Failed, sits on an automatic control, and has a note saying that it is not in effect because the control's check passes. The confirmation then states that any comment saved with the attestation will be deleted and that clearing cannot be undone. For an accepted risk, "reason" replaces "comment." The sentence about a comment that couldn't be loaded is not added, yet clearing still deletes a comment the developer cannot see.